A cloud engineer's company reaches Claude with AWS credentials. He found a command for confirming receipt of a self-hosted sandbox job, but it targets `api.anthropic.com` with an API key.

On Claude Platform on AWS, the beta Acknowledge Work endpoint uses a regional AWS host, and curl signs the request with SigV4:

```bash
curl https://aws-external-anthropic.$AWS_REGION.api.aws/v1/environments/$ENVIRONMENT_ID/work/$WORK_ID/ack \
    -X POST \
    -H 'anthropic-version: 2026-10-21' \
    -H 'anthropic-beta: managed-agents-2026-04-01' \
    --aws-sigv4 "aws:amz:$AWS_REGION:aws-external-anthropic" \
    --user "$AWS_ACCESS_KEY_ID:$AWS_SECRET_ACCESS_KEY" \
    -H "x-amz-security-token: $AWS_SESSION_TOKEN" \
    -H "anthropic-workspace-id: $ANTHROPIC_AWS_WORKSPACE_ID"
```

`--user` supplies the access key pair, and this example also sends the session token in `x-amz-security-token` and the workspace in `anthropic-workspace-id`, along with the version and beta headers. The request moves a work item from `queued` to `starting`. The pre-built environment worker in the SDKs and CLI calls it automatically, so he does not need to run it directly.